**How to wind down sensitivity label blocking in Claude**

Sensitivity label blocking, in beta for Claude Enterprise plans, keeps Claude from working with content that carries Microsoft Purview labels you choose. It depends on a Microsoft Entra tenant connected to your Claude organization. Undoing it fully takes one action in Claude and another in Microsoft Entra.

1. **Disconnect the tenant in Claude.** This ends blocking for every label on your organization's list. A second Claude organization connected to the same tenant keeps its own list, and the Microsoft 365 connector goes on blocking those labels.
2. **Decide whether to remove the Entra approval.** Disconnecting leaves the approval you gave Claude in place until someone removes it in Microsoft Entra. Deleting it withdraws the approval for all Claude organizations connected to the tenant, including ones that aren't yours.
3. **Delete the app, if you decided to.** An admin with at least the Cloud Application Administrator role goes to Entra ID > Enterprise apps and sets the application type filter to All applications. The admin then opens M365 Tenant Verification for Claude, goes to Properties, and clicks "Delete."
4. **Look for the record.** Your organization's audit logs show when a tenant was connected or disconnected and when a label was added or removed. They have no event for each item that was blocked.

The feature can also end without these steps. An organization that leaves the Enterprise plan or enables HIPAA loses label blocking. From then on it can't add labels, and the labels still on its list may not be blocked. Removing labels from the list remains possible.